**Adding and browsing federation rules in Go**

When a Go program must add a federation rule to an organization, it sends POST /v1/organizations/federation_rules and gets an `*anthropic.BetaFederationRule` back. When it must browse existing rules, it sends GET to the same address and gets a `*pagination.PageCursor[anthropic.BetaFederationRule]`. The Anthropic Go SDK exposes the first request as `New`, with `anthropic.BetaOrganizationFederationRuleNewParams`, and the second as `List`, with `anthropic.BetaOrganizationFederationRuleListParams`. Both hang off the beta service `client.Beta.Organization.Federation.Rules`.

```go
// newParams: anthropic.BetaOrganizationFederationRuleNewParams
rule, err := client.Beta.Organization.Federation.Rules.New(ctx, newParams)

// listParams: anthropic.BetaOrganizationFederationRuleListParams
page, err := client.Beta.Organization.Federation.Rules.List(ctx, listParams)
```